**How long an email invitation to a Claude artifact lasts**

Email invitations, in beta on Pro, Max, Ultra, Team, and Enterprise plans, give one specific person access to a Claude artifact. An invitation is pending until that person accepts it. A pending invitation expires after 30 days, while an accepted one has no expiry date. Each artifact can have up to 50 people invited from outside the organization, and pending and accepted invitations both count toward that number. The invitation emails are written in English.

Four events change what invited people can do.

*Access is set to "Only you."* The result depends on the plan. On Team and Enterprise, everyone invited from outside the organization loses access and their invitations are removed. On Pro, Max, and Ultra, invited people keep their access.

*The artifact is deleted.* Everyone who was invited loses access.

*The inviter leaves the organization or loses edit access.* Invitations from that person that are still pending stop working. Anyone who had already accepted keeps access until someone removes them.

*An organization owner turns off email invitations.* Invited people can't open the artifact until the setting is switched on again. Accepted invitations aren't deleted, and pending ones still expire 30 days after they were sent. One group is exempt: colleagues invited at a domain the company has verified keep access, provided they're signed in to another organization under the same parent organization and "Email invitations within your parent organization" is on. Inviting colleagues across organizations this way is in beta on Enterprise plans.